**Q: For a workplace harassment claim, does it matter who did the harassing? Curious how the claude-for-legal templates break this down.**

It matters for the fifth element. The claim-chart skill's element templates in Anthropic's claude-for-legal repository base Title VII hostile work environment on *Harris v. Forklift Systems, Inc.*, 510 U.S. 17 (1993). The baseline elements are membership in a protected class, unwelcome harassment, harassment based on a protected characteristic, harassment sufficiently severe or pervasive to alter the conditions of employment and create an abusive working environment, and employer liability. Employer liability depends on the harasser: the template points to *Faragher/Ellerth* for a supervisor and to *Vance v. Ball State University*, 570 U.S. 421 (2013), for a coworker. All five are a baseline to be checked against the controlling law in the jurisdiction.